# Credentials in a Zoom Video SDK App

The Zoom plugin is a Claude plugin for planning, building and debugging Zoom integrations. It lives in Anthropic's knowledge-work-plugins repository on GitHub, under `partner-built/zoom-plugin`. Its video-sdk skill carries a reference file, `environment-variables.md`, which lists the standard `.env` keys for Zoom Video SDK apps. For each key the file records three things: whether the key is required, what it is used for, and where its value can be found.

Two of those keys hold the app's credentials, and both come from the same place. In Zoom Marketplace, a developer opens the Video SDK app and reads them from App Credentials.

The first, `ZOOM_VIDEO_SDK_KEY`, is required and holds the Video SDK app identity. The second, `ZOOM_VIDEO_SDK_SECRET`, is also required, but the plugin's reference marks it "Yes (server only)". Its purpose is Video SDK token/signature generation, and that condition confines it to the server side of the app.

Naming is a point on which existing code can differ. According to the plugin's reference, some older samples use the shorter names `ZOOM_SDK_KEY` and `ZOOM_SDK_SECRET`. The reference advises preferring the explicit `ZOOM_VIDEO_SDK_*` names, which is the pattern that both credential keys above follow.